**Omitted, `null` and blank values in a Claude Tag `settings` object**

The `settings` object in the Claude Tag API (beta, Claude Enterprise only) follows these rules for changes:

- A setting left out is unchanged.
- A setting sent as `null` is cleared, so the Slack channel or workspace inherits it again.
- Blank `instructions` are cleared.

```json
{"settings": {"model": null}}
```

This example clears `model` and leaves the other five settings alone. The reply mode and a restricted pool have their own rules for `null`.